A backend developer at a food delivery company has begun merging two subagents and wants to know where to write the change up. The Changes section of `skill/templates/PLAN.md` in Anthropic's single-agent-loop-kit holds one block per change, filled in as the change is made. He copies the template's block, which has this heading:

```
### Item <n>: `<change>` (variant `<vN>`, branch or commit)
```

The heading ties together the item number, the change, its variant and the branch or commit where it lives. The block then opens with the comparison against the last kept variant: the table from `compare.py`, and the tokens used placed next to the estimate. A reader of his block sees the measured result first, along with how actual token use compared with what was estimated.